**`schema_enforcement_failed` in batches and through the OpenAI SDK**

`schema_enforcement_failed` means that structured output from a Claude model later than Claude 5.5 didn't match its schema, and two Claude API features present it in their own way. In batch results, the result type for such a request is `succeeded`. With OpenAI SDK compatibility, the response reports a `finish_reason` of `length`, which is the value also used when output reaches the token limit.